Proof that Anthropic got your answer shows up on the Safety Case itself. Under the Enterprise Frontier Safeguards beta, Anthropic closes a Safety Case (a potential policy violation sent for your review) when it reads a valid response. A single request to the Safety Cases API, which is in beta on select platforms, closes it immediately. For both the API and a response file, the confirmation to look for is the close reason `responded`.